Claude's Research feature produces reports, and the Claude Compliance API doesn't always list them as artifacts. In the Get chat messages response for a Claude Enterprise chat, a Research report can be missing from the message's `artifacts` array, which lists versioned documents that the assistant generated or updated. In that case the report's text is in the message's `content` instead.